The Strands Agents SDK, an open source kit for building Claude-powered autonomous AI agents, has a model-driven architecture. According to Anthropic's financial services guide to building autonomous AI agents, this architecture particularly suits financial analysis, where requirements evolve rapidly with market conditions. The guide adds that teams can iterate rapidly, adjusting agent behavior for new regulations, market conditions or investment strategies without rebuilding infrastructure.